# How to connect your own search server to Claude Desktop on 3P

Claude Desktop on third-party (3P) bundles a `websearch` server that runs searches in the desktop app. With `provider` set to `custom`, it sends those searches to a server that you run.

**1. Add the entry to `managedMcpServers`.** `headersHelper` is an executable that prints the auth header as a flat JSON object to stdout. The path shown is for macOS and Linux.

```json
{
  "managedMcpServers": [
    {
      "name": "Web search",
      "server": "websearch",
      "provider": "custom",
      "customUrl": "https://search.internal.example.com/v1/search",
      "headersHelper": "/opt/org/bin/search-headers"
    }
  ]
}
```

**2. Accept the request.** Each search arrives as an HTTP `POST` to `customUrl` exactly as written, with nothing substituted into the URL. It carries `Content-Type: application/json`, any headers from `headers` and `headersHelper`, and this body:

```json
{"q": "<search terms>"}
```

**3. Return results.** Reply within 15 seconds with a 2xx status and this shape:

```json
{"results": [{"title": "...", "url": "...", "snippet": "..."}]}
```

The app drops results that lack a `url` and uses at most 10. It truncates each `snippet` to 1,000 characters, or to 600 characters before version 20.10192.0.

**4. Expect repeats.** From version 20.10192.0, a timeout, a `429`, or a 5xx status can cause the app to send the same search up to two more times within 30 seconds.

**5. Know who sees the query.** A custom server pointed at a search index inside your boundary keeps the search backend inside your network, and so does a self-hosted MCP server. The inference provider still sees the query as part of the conversation, because the model emits the search call.